A developer at an online shop suspects that the payment step has become slow, but she has never learned the syntax needed to pull the numbers. Grafana Assistant, the Claude-powered assistant from Grafana Labs, writes the query for her. It automatically generates queries in PromQL and LogQL from natural language. She can type a question such as "What's the request latency for my checkout service?", and the assistant finds the relevant metrics and constructs the appropriate query. Anthropic's Grafana case study lists this automatic PromQL and LogQL generation among the things Grafana delivers with Claude and says it eliminates technical barriers, since traditional approaches required deep technical expertise to write queries.